**I'm new to this tunnel. Whoever deployed it brought our own TLS server certificate, and its CA is close to expiring. Which replacement procedure is mine, and can I start right away?**

For a Claude Enterprise MCP tunnel deployed with a server certificate that you supplied, use the procedure called "Replace the CA of your server certificate." On Helm the sign is the `serverCertSecret` value. Every `kubectl apply` or Kustomize install also uses this procedure, with the Helm steps.

Complete the preparation first. You need a terminal with OpenSSL 3 and access to each install, an Owner, and room for one more certificate authority (CA) under the tunnel's limit of two. Any `helm upgrade` also needs the chart version and digest, from your records or a recovered digest.